**Decision guide: does the Starburst plugin fit the task?**

The Starburst plugin in the Claude marketplace on claude.com connects Claude to the Starburst MCP server, where MCP stands for Model Context Protocol, a way of offering tools to Claude. Four questions help match a task against what the marketplace listing claims.

**Where does the data live?** The plugin is meant for securely retrieving data from a user's federated data sources, meaning separate data stores reached through a common point of access. The work that its listing describes takes place across Starburst catalogs, the groupings through which Starburst reaches data.

**What kind of work is needed?** Three activities appear in the listing: governed data discovery, lightweight sampling and execution of analytical queries. A task fits this description when it involves learning what data exists, inspecting a small portion of it, or running a query that answers an analytical question.

**Can the task run within the controls in place?** The listing says that the server enforces existing permissions, timeouts and result-size limits. A task that depends on data outside those permissions, on a query that outlasts the timeout, or on a result larger than the limit runs up against controls the server is described as enforcing.

**What form of output is wanted?** Results come back compact and structured, according to the listing, and are intended for effective AI agent workflows, in which a model such as Claude calls tools as steps toward finishing a task.